Dana teaches an evening class on working with data and wants to show students how a crawler gets built. She has installed the Zyte Web Data plugin for Claude Code, which turns plain-English prompts into Scrapy spiders (programs that crawl sites and extract data), and now needs to know what to type.

The entry point is the `/scrape` command. It takes a URL first, then a description of what to extract, written in ordinary language. The plugin's listing gives this example:

```
/scrape https://books.toscrape.com extract book titles, prices, and ratings
```

The URL tells the plugin which site to target, and the remaining words name the data she wants. From there the plugin walks her through its five stages, beginning with the extraction schema and ending with an assembled spider.